An `anthropic.` prefix on a Claude model ID signals that the ID was written for Amazon Bedrock, the service that AWS runs. An ID with nothing in front, for example `claude-sonnet-5-6` or `claude-opus-5-6`, is the first-party form. Although it also goes through AWS, Claude Platform on AWS expects the unprefixed form, so code moved over from Bedrock needs the prefix dropped.